**Toolset options with one meaning in both SDKs**

`configs`, `confirm` and `tool_configs` carry the same meaning in the Claude Python and TypeScript SDKs, on the beta browser and computer toolset classes.

| Python | TypeScript | Sets |
| --- | --- | --- |
| `configs` | `configs` | Which members (the toolset's individual tools) are enabled |
| `confirm` | `confirm` | The callable that approves or refuses each call |
| `tool_configs` | `toolConfigs` | Fields for the `tools` entry, such as `cache_control` |

All of them are passed to the constructor, and none can be changed once the instance exists.